**A bucket that is taken or was recently used**

Naming a bucket that is in use now, or that was in use a short time ago, produces an HTTP 409 error according to the Claude API beta reference. Recent use counts in the same way as current use, and in either case the fix is to choose another bucket. This error carries details of the type `BetaStorageInUseErrorDetails` and is identified by the code `storage_in_use`.